**Q: I copied a skill into place by hand, without using the Legal Builder Hub. I assume `/uninstall` can still clean it up for me?**

No, not unless the hub's records list it. The `uninstall` skill in claude-for-legal's Legal Builder Hub plugin tells Claude to uninstall only community skills installed through the hub. To verify that, Claude is to check this install log:

```
~/.claude/plugins/config/claude-for-legal/legal-builder-hub/install-log.yaml
```

It is also to check the installed starter pack table in CLAUDE.md. When the named skill is not recorded there, the instruction is to refuse and tell the user. So if your hand-copied skill has no such record, the skill directs Claude to decline and let you know.